An astronomy-club Q&A platform's renewal code crashed while handling an error, because the failed response wasn't JSON and `response.json()` raised. The crash hid what had actually happened to the club's tokens. Anthropic's Python refresh sample for Linked billing (Claude Platform OAuth, in beta) reads error responses through a small helper:

```python
def error_body(response: httpx2.Response) -> dict:
    try:
        body = response.json()
    except ValueError:
        return {}
    return body if isinstance(body, dict) else {}
```

Unparseable content yields an empty dict, and so does valid JSON that isn't an object, such as a list. Two checks depend on it. `error_body(response).get("type") == "error"` helps identify a `503` refusal, which also needs a `retry-after` header. `error_body(response).get("error") == "invalid_grant"` detects a refresh token that can't be used now. Both evaluate to False on a non-JSON response, so a non-JSON `503` is handled as a possibly lost refresh.